**`BetaServiceAccount` in the Claude API**

A `BetaServiceAccount` object represents a service account in the Claude API's beta organization endpoints. It is a named non-human identity that lives within the caller's organization, for example an account called `ci-deploy-bot`. A service account is a pure identity, made up of a name and an organization. Authorization is not held on the account itself; it lives on whatever references the account, namely federation rules.